**Reading the EFS role policies, I see statements like `ReadBucketTags` and `DescribeBucketKey`. Is Anthropic using those, and should I expect to redeploy as features grow?**

When the Enterprise Frontier Safeguards (EFS) CloudFormation template was written, Anthropic did not use these six statements: `ListUnfinishedMultipartUploads`, `ReadInventoryManifests`, `ListInventoryReports`, `ReadBucketTags`, `ReadIntelligentTieringConfiguration` and `DescribeBucketKey`. They are included so that a later use needs no update to your stack.

The roles follow the same reasoning. Every stack gets all seven, used or not, so that a later choice about what to keep in the bucket needs no stack update. Don't trim them, since roles and their policies must not be edited after deploying. No role can write, change or delete your review responses.